# Decision guide: sizing credentials for a Compliance API integration

The rule for the Claude Compliance API is to grant the smallest set of scopes (permissions attached to a key) that the integration needs. These questions narrow the choice.

**Does it only read the Activity Feed?**
An audit pipeline of this kind needs a Compliance Access Key with `read:compliance_activities` and no other scope.

**Whose events must it see?**
A key for a single organization is confined to that organization. A key for the parent organization of a Claude Enterprise tenant can access every organization under the parent, and with `read:compliance_activities` it reads events for the parent plus all linked organizations. Create that wider key through the Centralized Management procedure, since the regular claude.ai steps do not produce it.

**Does it read chats and files without removing them?**
An eDiscovery tool that works this way uses `read:compliance_user_data`. Leave `delete:compliance_user_data` off.

**Does it read and also delete?**
Issue two keys and split the scopes between them. If the read key leaks, whoever holds it cannot delete data.

**Is the organization a standalone Claude Console organization on the Claude API?**
Compliance Access Keys are available only within a Claude Enterprise tenant, so the credential here is a Console Admin API key. Timing decides what it can do, because its Compliance API scopes are assigned at creation and none are added later:

| To reach | Create the key while |
| --- | --- |
| The Activity Feed (`read:compliance_activities`) | the Compliance API is on for the organization |
| Safety Cases and Safety Notices | the Safety Cases API is available to the organization |